To get a profile created by `ant auth login` to supply the credential for a Claude API call while a key or token variable is exported, unset that variable. The Anthropic CLI otherwise picks `ANTHROPIC_API_KEY` or `ANTHROPIC_AUTH_TOKEN` ahead of the profile, apart from a profile given with `--profile` on `ant` 2.17.0 and later. The unsetting can be limited to one invocation by placing `env -u` in front of it, with `...` standing for the subcommand:

```sh
env -u ANTHROPIC_API_KEY -u ANTHROPIC_AUTH_TOKEN ant ...
```